The `supervisor-review-queue` skill in Anthropic's legal-clinic plugin for law school clinics does not present a formal review workflow as the right answer for every clinic. It calls the decision "genuinely an open question for clinic adoption" and says it depends on student experience level, caseload, and how the professor already runs supervision. According to the skill, some clinics want a formal gate in which the student drafts, the professor reviews and the output releases, while others find that too prescriptive and supervise through case rounds and one-on-ones.